An apartment maintenance portal passes every incoming identifier through a cleanup helper that lowercases it, cuts it to 64 characters, and splits off anything resembling a prefix. A developer adding Claude account login is about to send the tenant's user identifier through the same helper.

That identifier should skip it. With signing in with Claude (a Beta Service on Claude Platform), the person's identifier within the app is the `sub` claim of the ID token. Apps should treat `sub` as opaque, meaning they don't parse it or read meaning into its parts. It is case-sensitive, so lowercasing changes the value. It can be up to 255 ASCII characters long, so a 64-character cut can lose part of it.

The portal should save `sub` exactly as received, allow 255 characters for it, and compare it with a case-sensitive match.